**Q: Porting code from the Claude API to `bedrock-runtime`. On the Claude API, I turn on per-message effort with a beta header. Same thing on Bedrock?**

It differs. With the Amazon Bedrock InvokeModel API (`bedrock-runtime`), the beta value travels in the request body instead of a header. Put it in the `anthropic_beta` array, as this body field shows:

```json
"anthropic_beta": ["mid-conversation-output-config-2026-07-01"]
```

The effort change itself is still a `role: "system"` message in `messages`, with empty `content` and the new level in `output_config.effort`. Per-message effort is in beta on `bedrock-runtime` for Claude Fable 5.2, Claude Mythos 5.2, Claude Fable 5.1, Claude Opus 5.6, Claude Opus 5.5 and Claude Sonnet 5.6.